**Searching the stream for how the agent learned a run ended**

A developer reading a Claude Managed Agents (beta) event stream sees `workflow_run.status_ended`, then the events of a fresh agent turn, with no message between them to explain what the agent is reacting to. Nothing was dropped. The server informs the agent off the stream, in something that is not an event at all, and only the resulting turn is visible to the client. This hidden input is the dynamic workflow run's ending notice.